**I'm sending meeting transcripts to the Claude API with citations on, and the sentence splitting doesn't match the speaker turns. Is there a better document format?**

Use a custom content document. The citations feature accepts three document types: plain text, PDF and custom content. The API splits the first two into sentences automatically, whereas custom content lets you decide how large each citable piece is. For a transcript, you can put each speaker turn in its own text block, and Claude's citations then point at those blocks by index. Custom content is the recommended fit for lists, transcripts, text with special formatting, and any case that needs more granular citations. Plain text remains a good choice for simple prose.